Three member skills do most of the work in the twelve-step quoting chain of Claude for Manufacturing. The first five steps belong to `customer-inquiry-intake`, the sixth belongs to `data-consolidate` with its backflush check, and steps 9 through 11 belong to `quote-build`, which relies on its `hours-ladder.md` reference and finishes with two delimited documents. The design step at step 7, between consolidation and quote building, has no member skill. It is run directly by the skill that ties the others together as Chain 1, named `rfq-to-quote`.